**Finding out which model a Claude Code session is on**

A Claude Code session can run on a different model than the one you set, for example after a switch to a fallback model or under an organization's default. Two places reveal the model in use. If you have configured a status line, look there. You can also get the model along with your account information by running the `/status` command in the session.